# Decision Guide: Tunnels API or Admin API Tunnel Endpoints?

The Claude API currently has two path families for tunnels. The Tunnels API uses paths under `/v1/tunnels`, and the Admin API has endpoints at `/v1/organizations/tunnels`. The first supersedes the second.

**Starting a new integration?** Build on the Tunnels API, since it is the successor. Accept its terms first: it is in research preview, every call needs the header `anthropic-beta: mcp-tunnels-2026-06-22`, and it may change without a deprecation period.

**Already calling `/v1/organizations/tunnels`?** Those Admin API endpoints remain available during a migration window, so existing code has time to move. Plan the switch to `/v1/tunnels` rather than treating the older paths as permanent.

**Need the secret that runs a tunnel?** In the Tunnels API, call Reveal Tunnel Token at `POST /v1/tunnels/{tunnel_id}/reveal_token`. It reveals the tunnel's connector token, which has to be handled as a credential.

**Unsure which headers to send to Reveal Tunnel Token?** The endpoint lists three:

| Header | Type | Note |
|---|---|---|
| `anthropic-version` | optional string | For example, `2026-10-21` |
| `anthropic-beta` | optional array of AnthropicBeta | The Tunnels API requires `mcp-tunnels-2026-06-22` |
| `anthropic-workspace-id` | optional string | May be omitted |

The word "optional" beside `anthropic-beta` can mislead. For any Tunnels API request, including this one, the `mcp-tunnels-2026-06-22` value is required, so code that moves over from the Admin API paths has to send it.